Commercial rates in the Claude for Manufacturing plugin, such as labor rate, burden rate and margin rules, are not handled as credentials. The `onboarding` skill asks about them directly, following `interview.md` group 10. A rate typed at onboarding's step 10 is shown once, in the approval draft, and nowhere else in the conversation. If a user types a rate to any other skill, that skill does not use it for the run and does not repeat it, and offers the step 10 update instead. Both rules are set in the plugin's `shared/secret-config.md` under "Never repeat what was typed".